**How much parallelism should I promise my team after unblocking the lead agent?**

*I'm writing up expectations before we ship the change to our Claude Fable 5.1 coding harness. Can I say every run will overlap its work with the subagents?*

No. Even when the harness allows the lead agent (the delegating one) to continue while subagents run, Claude Fable 5.1 still often waits for them. The saved time comes from the runs in which it picks up other work instead. What you can tell the team is that on coding tasks, average time to completion goes down at similar quality, token usage, and cost. A run in which the lead waits matches normal Claude Fable 5.1 behavior and doesn't by itself indicate a harness bug.